**Q: `Limit` in Go, Claude Enterprise Plugins API list call: maximum results, or something else?**

It is the page size. Wherever the SDK or the `ant` CLI fetches more pages for you, this value decides how many items come back in each page, and it puts no ceiling on the total you receive. C# also spells it `Limit`, Java and Rust use `.limit()`, and elsewhere it is `limit`.

The Python SDK shows the effect:

```python
client = anthropic.Anthropic()

plugins = client.organization.plugins.list(owner_type="organization", limit=20)

# Automatically fetches more pages as needed.
for plugin in plugins:
    print(f"{plugin.id}: {plugin.name}")
```

An organization with more than 20 matching plugins sees more than 20 lines printed. To stop at a fixed count, end the loop in your own code.